Kenji wrote a function meant to log and approve each tool call his agent makes. In testing, the log has gaps: some calls ran without his function ever hearing about them.

This is how `canUseTool` works in the TypeScript Agent SDK. The option, passed to `query()` and `undefined` by default, holds a custom permission function of type `CanUseTool`. It is invoked only when the permission flow falls through to a prompt. Calls that are auto-approved by `allowedTools`, by allow rules or by `permissionMode` don't invoke it.

Kenji should therefore treat the callback as the place where prompts get answered, and check those three places when a call bypasses it. There is an exception in the other direction: an allow rule doesn't pre-approve the actions that no mode auto-approves.